**Layered protection for AI agents: Claude Managed Agents and NVIDIA OpenShell**

Anthropic describes the protection of an AI agent as a series of layers. The first consists of safeguards inside the model. Further layers sit outside the model and apply to what the agent does. Anthropic's September 28, 2026 post on its collaboration with NVIDIA names two products that add such outside limits: Claude Managed Agents, Anthropic's APIs for building and deploying agents, and OpenShell, NVIDIA's open source secure runtime.

Two design properties govern the arrangement. Each layer is designed to enforce its limits independently, so that protection does not depend on any single one. The layers are also modular, which lets a company adopt those that fit its setup.

Managed Agents contributes separation. The agent loop runs on one server, while the sandbox, the isolated environment where the work happens, is kept apart from it. Credentials, meaning passwords and access keys, are held in a separate vault, and the agent never sees them. Managed Agents also supplies audit trails, which record what each agent did, and it integrates with the access controls a company already has. Its governance features give agents access to real systems with scoped permissions, identity management and execution tracing built in.

OpenShell contributes rules about reach. Its starting position is to block everything unless a rule allows it. Each tool an agent tries to use is checked, and rules are applied to the files, network connections and data that the agent accesses. Enforcement takes place outside the agent. Every decision is logged, whether OpenShell allowed the action or blocked it.